**1M token context window in Claude Code**

Claude Code on paid Claude plans (Pro, Max, Ultra, Team, Enterprise) gives a 1M token context window to Claude Fable 5.2, Claude Fable 5.1, Claude Fable 5, Claude Opus 5.5, Claude Opus 5, Claude Opus 4.8, Claude Opus 4.7, Claude Sonnet 5.5, Claude Sonnet 5 and Claude Haiku 5.5. The context window is the amount of content, in tokens, that a model can take in. Claude Opus 4.6 and Claude Sonnet 4.6 can also reach 1M in Claude Code, but they need a `[1m]` model selection and, on some plans, usage credits.